Input shape and behavior are kept in separate classes when a tool is written for the tool runner (beta) in the Claude API's Ruby SDK. Parameters, including an optional one restricted with `Anthropic::InputSchema::EnumOf`, belong in a subclass of `Anthropic::BaseModel`. The description (`doc`), the link to that input class (`input_schema`) and the `call(input)` method belong in a subclass of `Anthropic::BaseTool`.

```ruby
class GetWeatherInput < Anthropic::BaseModel
  required :location, String, doc: "The city and state, e.g. San Francisco, CA"
  optional :unit, Anthropic::InputSchema::EnumOf["celsius", "fahrenheit"],
           doc: "Temperature unit"
end

class GetWeather < Anthropic::BaseTool
  doc "Get the current weather in a given location"
  input_schema GetWeatherInput

  def call(input)
    JSON.generate({temperature: "20°C", condition: "Sunny"})
  end
end
```